# Briefing: Scope of the material-contract-schedule Skill

**What it is.** material-contract-schedule is a skill in the corporate-legal plugin, published in the GitHub repository anthropics/claude-for-legal. It builds the material contracts disclosure schedule for a purchase agreement from diligence findings.

**Where it sits.** The skill has two handoffs. Upstream, diligence-issue-extraction supplies contract-level findings, which are the skill's input. Downstream, closing-checklist receives the consent items, which go on the checklist.

**What it leaves to others.** The skill states three limits:

- The materiality definition is not its decision. That definition is in the purchase agreement.
- Obtaining consents is outside its job. It tracks which consents are needed.
- Drafting the rep (the representation that refers to the schedule) is not part of its work. It populates the schedule that the rep references.

**How consents are tracked.** Step 5 of the workflow tells Claude to build a consent tracking overlay, a record of which scheduled Material Contracts require consent. The overlay is internal and is kept separate from the disclosure schedule itself.

**How the list is tested.** The agreement's definition consists of prongs, the individual tests that make a contract material. Before delivery, the skill's cross-check compares the schedule with those prongs in two directions. A contract that met a prong must be listed, which is the completeness test. A contract that met none must be absent, which is the no over-disclosure test. The skill explains the second test by noting that the schedule serves a rep and is "not a data dump."